To label thinking and answer separately in streamed output, a TypeScript app using the Claude API needs to know when each block opens and what kind it is, before its content arrives. That signal is the `content_block_start` event, and the kind is read from `event.content_block.type`.

```typescript
// stream comes from client.messages.stream(...)
for await (const event of stream) {
  if (event.type !== "content_block_start") continue;
  if (event.content_block.type === "thinking") console.log("\n[Thinking...]");
  if (event.content_block.type === "text") console.log("\n[Response:]");
}
```